A team maintains a contract-renewal agent on Claude Opus 4.5. They want Claude to reason after each database lookup, yet thinking shows up only at the start of the turn.

The behavior they want is interleaved thinking, meaning reasoning between tool calls. Claude Opus 4.5 and Claude Haiku 4.5 get it in only one way: extended thinking combined with a beta. In the Messages API, the required beta header for these two models is:

```text
interleaved-thinking-2025-05-14
```

Extended thinking is deprecated, and interleaving under it needs a beta. The team can send the header along with extended thinking on Claude Opus 4.5. On a model such as Claude Opus 5.6 on the Claude API, interleaved thinking has Available status and is on by default as part of adaptive thinking.